Months ago, Marcus gave Claude a bundle of access in his design studio's project channel, including a connector to an outside service. The studio has now shared that channel with a client company through Slack Connect, and Marcus assumes the old setup stopped counting when outsiders arrived.

In Claude Tag it still counts. Once Claude is turned on in a Slack Connect channel, bundles attached directly to that channel apply there, and that includes bundles attached before the channel was shared. Claude can also use those bundles' connectors for the other company's people in the channel, so the client's staff benefit from the same connectors.

Before turning Claude on, Marcus can open the channel's page on the **Channels** tab at `claude.ai/admin-settings/claude-tag` and review **Claude's access**. To take off a bundle added directly there, he opens its row menu and selects **Remove from** followed by the channel's name.